While comparing tents for a first camping trip, a warehouse supervisor wants pictures next to Claude's descriptions and goes looking through the settings for a photo option. There isn't a separate one to find. Image results are part of web search in Claude: when web search is enabled, Claude can search for images and display them directly in the conversation, alongside its text response.

With a supported model such as Haiku 5.5, he clicks the "+" button in the lower left corner of the chat window, selects "Web search," and asks Claude to find photos of the tents he is considering. The new Claude experience has no toggle, and Claude searches when it helps. On Team or Enterprise plans, an Owner or Primary Owner must first enable web search. Each image includes a source link to the original page.